**`review-cases/`, `review-summaries/`, and `review-notices/`**

`review-cases/`, `review-summaries/`, and `review-notices/` are the prefixes that hold Safety Case files in a customer-owned bucket for Enterprise Frontier Safeguards (EFS, in beta) on Claude Platform. Anthropic writes all three, along with `transcripts/`, which holds Transcripts. A fifth prefix, `review-responses/`, contains the responses that your own team writes. Files under every one of these prefixes expire through the lifecycle rules in the setup file, after the number of days set for each.